`anthropics/claude-plugins-official` is the GitHub repository of the official Anthropic plugin marketplace for Claude Code. When it is the sole entry in `strictKnownMarketplaces`, the managed allowlist of marketplace sources, users can use the official marketplace and no other. An administrator sets it in `managed-settings.json`:

```json
{
  "strictKnownMarketplaces": [
    { "source": "github", "repo": "anthropics/claude-plugins-official" }
  ]
}
```

An empty array has a different effect: it blocks every marketplace source, the official one included.